Standard JSON Schema is the format for describing a tool's arguments on the Claude API, but only part of it is supported once a tool is marked `strict: true`. Anyone bringing an existing schema should therefore compare it with the supported subset. These limitations apply to the `input_schema` of tools that use strict tool use, the feature that makes Claude's inputs follow the schema.